**Reconciling a Claude API eval with the bill**

Spending records can disagree with an eval's results file. The table lists three harness behaviors that create such gaps in an eval of a Claude API application, and what closes each one.

| Hidden behavior | Effect | Remedy |
|---|---|---|
| Zero-delay retries on 429/529 errors | Cost multiplies invisibly, and one 429 can tear down the batch | Jittered backoff, capped attempts, attempt count on each row |
| Whole failed cases re-run | Extra attempts consume tokens | Count every attempt's usage |
| Another model serves the request | Substitution may show up nowhere else | Fail the attempt loudly, and cross-check the aggregate once |

**Retries.** Disabling them is no solution. Transient 429 and 529 errors would then register as failures and could unfairly penalize one variant or one time of day. Instant retrying is the worse mistake of the two. A per-row attempt count puts "attempts run versus attempts scored" into the data, where it no longer takes an invoice to see it, and it also allows retries to be excluded from latency.

**Case re-runs.** A runner that repeats a failed case must choose which grade lands. Strict grading is the default, so a case that fails first and passes later is still a fail. That choice affects the grade only. The usage of discarded attempts is counted along with the rest.

**Served model.** When the response's `model` differs from the requested model, the attempt should fail loudly. The one exception is documented alias-to-snapshot resolution, where an alias resolves to a specific model snapshot. If the provider makes usage or billing records available, compare the run's aggregate with them one time as an independent check for silent substitution.